`/build-zoom-rest-api-app`, `/build-zoom-meeting-sdk-app` and `/build-zoom-video-sdk-app` are slash workflows in the Zoom plugin for Claude that route the user into implementation material. `/build-zoom-rest-api-app` leads to Zoom REST endpoints, scopes and resource patterns. `/build-zoom-meeting-sdk-app` leads to the details of implementing embedded Zoom meetings, and `/build-zoom-video-sdk-app` leads to the details of implementing custom video sessions. Their skills sit in `skills/rest-api/`, `skills/meeting-sdk/` and `skills/video-sdk/`.